For Claude in Claude Cowork to produce output that looks real, it needs raw materials to build with, such as a logo, a brand template, a slide master or a font. These files can be placed in a skill, the folder of files and resources that serves Claude as a reusable playbook for one kind of work. Within a skill, raw materials of this kind are called assets.